Suppose a developer has declared an agent in a Markdown file and created it on the Claude API with this command, which needs `ant` CLI version 1.30.0 or later:

```bash
ant apply agents/summarizer.md
```

The agent now exists as a resource with its own ID, and the developer wants to run it. Two routes are open: the `ant` CLI or an SDK. On both routes, the action that runs the agent is starting a session in Claude Managed Agents. The same holds after a later `ant apply` updates the agent from an edited file.